**Q: Anthropic managed Claude on Google Cloud, PHP app in a container. Can the workspace ID come from an env var, and do I need extra packages?**

Yes on both counts. The Anthropic PHP SDK supports Claude Models on Google Cloud (Anthropic managed) through `Anthropic\GoogleCloud\Client`, and you can supply the workspace by setting the `ANTHROPIC_GOOGLE_CLOUD_WORKSPACE_ID` environment variable. The alternative is the `workspaceId` constructor argument:

```php
// $workspaceId holds your workspace ID
$client = new Anthropic\GoogleCloud\Client(workspaceId: $workspaceId);
```

The extra package is `google/auth`, which this client requires as a soft dependency, so include it in your container build. Note that `Anthropic\GoogleCloud\Client` is in beta. It is also distinct from `Anthropic\Vertex\Client`, the class for the Google managed offering.